**Q: We're turning on Linked billing. Does every Claude API call from our back end now need a beta header, and which one?**

Only some calls do. The beta header for Linked billing is `user-profiles-billing-2026-10-01`, and it's required only on requests that send the `billing_policy` field. A request without `billing_policy` doesn't need this header.

For context, Linked billing is the beta Claude Platform OAuth feature in which a customer links their Claude organization to your app, and you then choose on each request whether you or that customer pays. A practical rule for your back end is to attach `user-profiles-billing-2026-10-01` wherever the code adds `billing_policy` to a request.